**When an exact version isn't enough in a Claude directory plugin**

Writing `@1.2.3` after a package name doesn't satisfy the Claude plugin directory inside a hook, a script (server-starting scripts included), or a `` !`…` `` line in a skill. Each of these also requires a lockfile. If your organization has Verified status, the scan that runs after submission turns away a new plugin with this gap, and likewise an update that introduces one, while code already in your live version may stay as it is. The finding to look for is **Installs code in a way the directory can’t check**.